**No conversion between currencies**

Ranking one supplier's price against another's requires both to be in the same stated currency. The comparison step of the `supplier-quote-request` skill does not convert amounts to get there: prices remain as each supplier denominated them. A bid that named no currency, or that named a different one, is left out of any ranking against the other. The behavior comes from the claude-for-manufacturing plugin's supplier-bid contract, published by Anthropic, which applies it when `currency` is null or two currencies appear across bids.